Arbitrary code execution, social engineering, supply chain attacks, and privilege escalation are four threats to a user who installs a local Model Context Protocol (MCP) server with one click. A dialog that shows the exact command and waits for explicit approval before installation is meant to address all four, although some risk persists even when a client has it. That requirement for MCP clients comes from SEP-1024, created 2025-07-22 and now Final. Authoritative requirements are found in the current specification, since the SEP records only the design as accepted.